Retirement notifications for Claude models come through two channels. Anthropic announces the retirement on its model deprecations page, and it emails customers who have active deployments of that model on the Claude API. For publicly released models the notice period is at least 60 days. Anyone using a cloud platform, including one that Anthropic operates, should look up the retirement dates that apply there and should not rely on an email.